A teaching assistant is preparing a Jupyter lab in which students ask questions about Toronto, Seattle, Chicago, Boston and Houston. He wants the students to see that the notebook calls Claude, and at which address.

The Claude Cookbook tutorial "Multi-document agents" (Python, LlamaIndex, Claude Opus 5.5, published March 2, 2024) makes these calls visible. It sets the root logger to the INFO level and sends log records to standard output:

```python
import logging
import sys

logger = logging.getLogger()
logger.setLevel(logging.INFO)
logger.handlers = []
handler = logging.StreamHandler(sys.stdout)
handler.setLevel(logging.INFO)
logger.addHandler(handler)
```

With that setup, requests to Claude appear in the notebook output as this line:

```
HTTP Request: POST https://api.anthropic.com/v1/messages "HTTP/1.1 200 OK"
```

The line shows LlamaIndex sending queries to Anthropic's `/v1/messages` endpoint. One question produces several such lines, interleaved with the agent's Thought, Action, Observation and Answer steps.